Which work-product header an output carries, and how a feature falls back without its connector, have to be decided consistently across every skill in the employment-legal plugin from Anthropic's claude-for-legal repository. Three sections of the plugin's config CLAUDE.md drive those choices: `## Who's using this`, `## Available integrations` and `## Outputs`. Writing them is the job of the cold-start-interview skill, which directs Claude to place them right after the config file's first section, using the template at `${CLAUDE_PLUGIN_ROOT}/CLAUDE.md`.